# What survives? Memory outcomes for each way a session winds down

Suppose an agent in a self-hosted Claude Managed Agents sandbox (memory stores in beta) has just edited one memory and deleted another. Both changes exist only on local disk, because `write` and `edit` alter the sandbox copy and the worker, your process that mounts the store, carries changes to the store later. The outcome depends on what happens next.

| Next event | Edited file | Deletion | Store directories |
| --- | --- | --- | --- |
| Session goes idle (SDK worker) | Uploaded immediately | Not sent | Kept until the final sync |
| Worker stopped gracefully mid-session | Uploaded | Not sent | Removed |
| Session's work item stopped | Uploaded | Not sent | Removed |
| Worker killed | Lost if unsynced | No teardown runs | Left behind |

A deletion reaches the store only when `memory_sync_deletions` is `"enabled"`, which is the default, and a later sync finds the file still absent. In the first three rows no deletion is sent, so the memory stays in the store unless an earlier sync had already removed it.

The idle row deserves attention for a second reason: that upload is one-way. The SDK worker downloads nothing, so an idle session doesn't pick up memories that others have added. With no tool calls, nothing further syncs until the final sync.

That final sync begins when the session ends or has stayed idle for the worker's idle limit, which is 60 seconds unless you change it. It can take up to 60 seconds, and any change not uploaded by then is lost. Afterward the worker removes the directories that it created.